``Unexpected value(s) `<value>` for the `anthropic-beta` header.`` is the message of a 400 `invalid_request_error` from the Claude API. It appears in two cases. In the first, the value sent in the `anthropic-beta` request header does not exist. In the second, the value exists but is not enabled for the caller's organization. The wording is identical both times, so the message cannot tell you which case applies.